**I'm scripting a little watcher that tells me when EFS data starts landing in Cloud Storage. What should it poll, and can I trust the signal?**

Point it at `safeguards-data/slab/` inside your organization's folder of the bucket. That is where new objects should appear after you send test requests to a new Enterprise Frontier Safeguards (EFS) workspace on Claude Models on Google Cloud (Anthropic managed). EFS is in beta.

The signal has one condition. A new object under that path shows that the change took effect only when no other workspace already sends data to the bucket. If one does, the watcher's alert tells you nothing about the new workspace, and you need to ask your Anthropic account team before sending real traffic. On an unshared bucket, continue with test requests only for 10 minutes after the first new object.